**Onboarding note: preserved thinking for people building on Managed Agents**

Welcome to the agents team. Some of our services call Claude through the Messages API and others run on Managed Agents, so you should know where preserved thinking applies to each. The term refers to the rules that determine which thinking blocks from earlier turns a Claude model can use again.

You will not find a step to activate it. For a supported model, it is always on in both APIs. What varies is support: only select models have it, and the selection depends on the platform.

For Managed Agents, three platforms are in play:

1. **The Claude API** covers nine models: Claude Fable 5.2 and 5.1, Claude Mythos 5.2 and 5.1, Claude Opus 5.6 and 5.5, Claude Sonnet 5.6 and 5.5, and Claude Haiku 5.5.
2. **Claude Models on Google Cloud (Anthropic managed)** covers those nine as well.
3. **Claude Platform on AWS** covers seven: Claude Fable 5.2, Claude Fable 5.1, Claude Opus 5.6, Claude Opus 5.5, Claude Sonnet 5.6, Claude Sonnet 5.5, and Claude Haiku 5.5.

On each of the three, the Messages API has the same model set as Managed Agents, so one list per platform is enough.

Watch the parenthesis when someone says "we run on Google Cloud." Claude Models on Google Cloud (Google managed) supports preserved thinking for the same nine models as its Anthropic managed sibling, but it lists the feature for the Messages API alone. Ask which offering is meant before you plan an agent around it.